A solar installer's quoting tool has uploaded a customer's electricity usage export and holds its ID. The developer now needs that export to be in place, at a known location, when the agent's run begins.

In Claude Managed Agents, a file is mounted into a new session by listing it in `resources:` when the session is created. For the Ruby SDK's beta method `client.beta.sessions.create`, the entry is a hash with three keys: `type: "file"`, the `file_id` of the uploaded file, and a `mount_path` such as `"/data.csv"`.

```ruby
session = client.beta.sessions.create(
  agent: agent.id,
  environment_id: environment.id,
  async_tools: {type: "enabled"},
  resources: [
    {type: "file", file_id: file.id, mount_path: "/data.csv"}
  ]
)
```

In this call, `file` is the result of `client.beta.files.upload`, and `agent` and `environment` were created earlier.